An organization wondering where the work happens after someone tags `@Claude` in Slack has two possible answers: a sandbox run by Anthropic, or an environment the organization has pinned. In either case the thread is given its own Claude Code session, acting under its own agent identity. This arrangement is the hosting that Claude Tag, Anthropic's Slack app, provides so that teams do not have to build it.